**Decision guide: measuring budget, cost limit and paid levers in a Claude latency search**

A measured latency search weighs many speed changes (levers) to a Claude API workload on an eval. Some levers raise what each task costs, so two spending questions have to be answered along with the plan.

**How much may the measuring itself consume?** This is the budget for measuring, stated in dollars and in time. It can cover the whole plan, or a smaller plan that says what it leaves out.

**How much may each task cost?** This is the cost limit per task. It is a separate decision, and an approved measuring budget does not answer it.

The second answer determines how paid levers are handled:

| Situation | What happens to paid levers |
|---|---|
| A cost limit per task has been named | The default restriction on measuring them does not apply |
| Speed at any price has been accepted | The default restriction on measuring them does not apply |
| Neither has been stated | They are priced and described but left unmeasured, except for pairings that could stay within the limit |

Larger models and higher effort levels need special handling. They count as paid levers, yet nobody knows their cost per task until they have run. The sweep over model, effort and thinking therefore includes them in its quick first pass, and the cost observed there is what they are judged on.

Both answers shape the ending too. The search delivers two results: the best one at or below today's cost, and the best one inside the cost limit per task.